# Briefing: the numbers in Anthropic's Hume AI case study

**Subject.** Hume AI uses Anthropic's Claude to power natural, empathetic voice conversations. Anthropic's case study says these conversations help Hume's customers build trust with users in healthcare, customer service, and consumer applications. The conversations run on EVI, Hume's voice-to-voice AI platform, which is integrated with Claude. Every figure below is as reported in that case study.

**Volume.** The headline metrics listed over 2 million minutes of AI voice conversations completed. The body of the case study gave a slightly different wording: over 1 million distinct conversations totaling nearly 2 million minutes of interaction time.

**Conversation length.** An average conversation lasted 3 minutes, and many extended beyond 30 minutes.

**Model preference.** In the headline metrics, 36% of users chose Claude, a higher share than any external large language model (LLM) integrated with Hume's speech-language foundation model. The body described the figure in terms of developers: they created hundreds of thousands of custom EVI configurations, and Claude models were the most popular choice at 36% of all specified AI model selections.

**Cost and speed.** Prompt caching, the reuse of repeated prompt content across requests, helped Hume reduce costs by 80% and decrease latency by 10% or more. The headline version stated the latency change simply as a 10% decrease.

| Measure | Reported figure |
|---|---|
| Minutes of conversation | Over 2 million (headline); nearly 2 million (body) |
| Distinct conversations | Over 1 million |
| Average length | 3 minutes |
| Claude's share of specified model selections | 36% |
| Cost reduction from prompt caching | 80% |
| Latency decrease from prompt caching | 10% or more |